**Q: Private Equity plugin for Claude: which skills ship with it?**

Six skills appear under "What's included" on the Private Equity plugin's Claude marketplace listing: `ai-readiness`, `dd-checklist`, `dd-meeting-prep`, `deal-screening`, `deal-sourcing`, and `ic-memo`. In these names, "dd" is short for due diligence and "ic" for investment committee. Two of them handle new deals, with `deal-sourcing` finding target companies and `deal-screening` evaluating inbound opportunities. Another two support diligence: `dd-checklist` produces checklists, and `dd-meeting-prep` gets a team ready for diligence meetings. The `ic-memo` skill drafts the memo for deal approval, while `ai-readiness` looks across a portfolio for the highest-leverage AI opportunities.